**Decision guide: which Managed Agents object answers which question**

The beta Sessions API for Managed Agents spreads information about a session across several objects. The question being asked determines which one to read.

**If the question is what the session's agent was at the start,** read `BetaManagedAgentsSessionAgent`. It is the resolved `agent` definition for the session, a snapshot from session creation time.

**If the question is which agent runs one thread,** read `BetaManagedAgentsSessionThreadAgent`. It resolves the `agent` definition for a single `session_thread`, and its snapshot dates from the creation of the thread, not the session.

**If the question is who is on the multiagent roster,** do not look on the thread's agent, because the roster is not repeated there. Read it from `Session.agent`.

**If the question is which agents a coordinator may spawn as session threads,** look for a `BetaManagedAgentsSessionMultiagentCoordinator`, recognizable by `type: "coordinator"`. Its `agents` array holds full agent definitions, and each entry is either a `BetaManagedAgentsSessionThreadAgent` or a `BetaManagedAgentsAdvisor`.

**If the question is how many tokens went into creating prompt caches,** read `BetaManagedAgentsCacheCreationUsage`, which separates that usage by cache lifetime.

**If the question is how often server-executed tools were invoked,** read `BetaManagedAgentsServerToolUsage`, which gives a cumulative count for each tool.